**Claude Code Managed Settings Configuration endpoints (Claude beta API)**

Get Claude Code Managed Settings Configuration retrieves two things for an organization: its Claude Code managed settings mode and its RBAC Group order. Update Claude Code Managed Settings Configuration changes the mode, the order, or both, and does so in one atomic write. These Claude beta API endpoints use a single path:

```
GET  /v1/organizations/claude_code/managed_settings/configuration
POST /v1/organizations/claude_code/managed_settings/configuration
```